A consultant advising a retailer on AI spending wants a stated rationale for building a product with one class of model and running it with another. Paul Smith, Chief Commercial Officer of Anthropic, gave one for Style Advisor, the AI stylist J.Crew launched on JCrew.com on November 12, 2026. He said J.Crew's team "used a frontier model to build the experience and faster, more efficient models to run it, so customers get quick answers that stay true to the brand's styling." In the project, Claude Fable 5.1 and Claude Opus 5.5 were used for planning and the prototype, while Claude Sonnet 5.5 and Claude Haiku 5.5 work in each conversation. The quoted claim about speed and brand consistency is Smith's.